**Q: My Claude Code `Stop` hook didn't run when I interrupted Claude, and it skipped an API error too. Bug?**

Both are intended. `Stop` hooks fire whenever Claude finishes responding. A user interrupt doesn't fire them, so use the `Interrupt` event for that case. An API error fires `StopFailure` instead of `Stop`.

To react to all three endings, configure `Stop`, `Interrupt` and `StopFailure` as sibling keys inside the single `hooks` object of your settings file. A `command`, `http` or `mcp_tool` hook on `Interrupt` has a default timeout of 30 seconds.